**I thought returning `ok: false` from a prompt hook blocks anything. Why doesn't it reject permission requests in Claude Code?**

The effect of `ok: false` depends on the event, and on `PermissionRequest` it doesn't deny the request. You can configure a prompt hook (`type: "prompt"`, an LLM-evaluated hook) on that event, but a negative verdict from the model won't turn into a denial. To deny an approval from a hook, use a command hook that returns `hookSpecificOutput.decision.behavior: "deny"`. Switching to an agent hook won't help: if you configure `type: "agent"` on `PermissionRequest`, Claude Code skips it and the permission flow proceeds unchanged.